**Q: I'm brand new to this and keep seeing the word "skill" around Claude. What does it actually mean?**

Anthropic's skill-creator guide, kept in the plugin-dev plugin of the anthropics/claude-plugins-official repository, defines skills as modular, self-contained packages. Each package extends Claude's capabilities by providing specialized knowledge, workflows and tools.

The guide offers an analogy: skills are like "onboarding guides" for specific domains or tasks. In its words, they "transform Claude from a general-purpose agent into a specialized agent equipped with procedural knowledge that no model can fully possess." Procedural knowledge here means knowing how a particular job is done, and a skill is the package that supplies it for one domain or task.